An architecture firm's internal tools team has two requests on its desk. One asks for a button that rewrites a project description. The other asks for a helper that keeps its state while working in a cloud sandbox that the team does not want to run itself.

On Claude Platform these map to different endpoints. The button is a direct model interaction, so it goes through the Messages API (`POST /v1/messages`). The helper fits Claude Managed Agents, the managed agent infrastructure, which is used through three APIs that are all in beta:

* **Agents** (`POST /v1/agents`) defines reusable, versioned agent configurations.
* **Environments** (`POST /v1/environments`) configures sandbox templates for agent sessions.
* **Sessions** (`POST /v1/sessions`) runs stateful agent sessions in managed cloud sandboxes.

Claude Managed Agents is available through the first-party Claude API, Amazon Bedrock, Claude Platform on AWS, and Claude Models on Google Cloud (Anthropic managed).